**Q: We reach Claude through the Google managed option on Google Cloud. What endpoint types exist, and do Anthropic's retirement dates apply to us?**

Claude Models on Google Cloud (Google managed) offers three kinds of endpoint: global, multi-region and regional.

As for retirement, this platform sets its own model lifecycle dates. Anthropic's commitments, such as keeping Claude Sonnet 5.6 until at least December 21, 2027, cover the platforms that Anthropic operates, so don't assume that they carry over to the Google managed offering. Check that platform's own schedule when you plan a migration. A separate offering, Claude Models on Google Cloud (Anthropic managed), has a nearly identical name, so confirm which of the two your project uses.